**Our project has lots of skills, but for one job I'd like Claude to use just the `pdf` and `docx` ones. What does that look like in code? We have both Python and TypeScript services.**

Pass the two names as a list in the Claude Agent SDK's `skills` option. In Python:

```python
options = ClaudeAgentOptions(skills=["pdf", "docx"])
```

And in TypeScript:

```typescript
const options = { skills: ["pdf", "docx"] };
```

Hand those options to `query()`, and Claude can invoke only `pdf` and `docx` in the main conversation. The list selects among skills the SDK discovers on disk, so both still need to exist as `SKILL.md` files in a loaded location. If you also supply an explicit `tools` list, add `"Skill"` to it. Subagents and direct `/<name>` dispatch aren't limited by this list.